Oskar's MCP server already sends users to a link so that they can connect their calendar provider. It works well, and he wonders whether the same trick could serve as the sign-in for his own server.

The first use is supported and the second is prohibited. URL mode elicitation in the Model Context Protocol (MCP) lets a server direct a user to an external URL, and it enables the server to act as an OAuth client to third-party resource servers such as the calendar provider. That external authorization is separate from MCP authorization, the OAuth flow between the MCP client and the MCP server.

Under the 2026-07-28 specification, MCP servers MUST NOT rely on URL mode elicitation to authorize users for themselves. Oskar keeps URL mode, introduced in `2025-11-25` and subject to change, for the calendar connection and uses MCP authorization for access to his server.